`401` `authentication_error` with the message `Authentication failed` is the response to a denied Workload Identity Federation (WIF) exchange on the Claude API. The error is opaque: its message is fixed whichever check failed. In most cases, the deny reason appears in the attempt's entry on the authentication history page of the Claude Console, at `platform.claude.com/keys/workload-identity?tab=history`.